**HTTP `429` and HTTP `503`: one retry rule each**

In the Claude Admin API's project tags beta (beta header `ce-project-tags-2026-10-09`), these two statuses both call for another attempt, but the timing differs. With `429`, read the `retry-after` response header, pause for that many seconds, and then resend the request. With `503`, resend the request. If the failed call was a `POST`, its change might already be in place, and repeating it leaves the same result.